To keep costs down, the author of a meeting-notes bot wrote a pre-check that downloads each link shared in a meeting, measures it, and strips out the big ones before calling Claude. It is slow, and it duplicates work.

The web fetch tool has a built-in safeguard, `max_content_tokens`, which protects against inadvertently fetching large content that would consume excessive tokens. Its value should come from the use case and the budget. As a guide, an average 10 kB webpage uses about 2,500 tokens and a 500 kB research paper PDF about 125,000. On the Messages API the parameter sits on the `web_fetch` tool, and the number below is this bot's own choice:

```json
{
  "type": "web_fetch_20250910",
  "name": "web_fetch",
  "max_content_tokens": 30000
}
```

In Managed Agents, the same setting goes on the agent toolset's `web_fetch` entry.